A finished Claude Code self-hosted Agent Proxy (public beta) runs alone on its own VM or Kubernetes pod, under a non-root account. It passes the `doctor` check, with one exception: in a pod, the update-host line does not have to pass. The Agent Proxy key, issued in organization settings, exists only in the place where the proxy reads it. The certificate authorities (CAs) that you created for the proxy are used by the proxy and by nothing else.